"The new setting must just be more expensive," concludes a developer whose crossword-clue generator costs more per puzzle after a change of Claude model. Nothing threw an error, the clues read fine, and the long style instructions at the top of each request were untouched.

The likelier suspect is Claude's prompt caching, which reuses a repeated prompt prefix. Its dominant failure mode is silent invalidation: the cache stops being read without any announcement. A change of model or effort can turn a healthy cache into a cost regression that looks like model behavior.

Before blaming the model, the developer should look at `cache_read_input_tokens` in the API responses and confirm that it is nonzero, that cache breakpoints are set, and that the cached prefix holds no dynamic content. If reads have dropped, the cost comparison isn't trustworthy until the specific invalidator is found.